**Migration plan: moving traffic from Claude Sonnet 5.5 to Claude Sonnet 5.6 on the Claude API**

*Starting point.* Our organization is on the Build tier. Claude Sonnet 5.6 and Claude Sonnet 5.5 share one set of Messages API rate limits there: 5,000,000 input tokens per minute (ITPM) and 1,000,000 output tokens per minute (OTPM). Switching models leaves total usage unchanged and below both figures.

*Risk.* A one-step cutover can still return 429 errors. Each model has its own ramp limit, a cap on how quickly an organization's token usage on that model can grow, and ramp limits can apply to any model. A sudden jump in usage trips it even with ITPM and OTPM headroom left, and so can a burst lasting a few seconds.

*Where Claude Sonnet 5.6 starts.* The ramp limit equals our highest per-minute usage of the model in the recent past plus an increment called the step. We haven't used Claude Sonnet 5.6 recently, so we plan around the starting amount, the floor that applies even without recent use. Successful traffic lifts the limit until it meets the rate limit.

*What we won't assume.* A step or starting amount observed on Claude Sonnet 5.5 is not carried over. Both values vary by model and can change.

*Procedure.*
1. Route a small share of traffic to Claude Sonnet 5.6 and shift more gradually.
2. After a ramp limit 429, wait at least the seconds in `retry-after` before retrying.
3. Hold at a volume where requests succeed, then add one step per minute at most.

*Rollback.* A period of lower usage brings a ramp limit back down, so a late return to Claude Sonnet 5.5 must also be gradual.